**`files-api-2025-04-14` and `skills-2025-10-02` after August 27, 2026**

These two beta headers stopped being sent by `client.beta.files` and `client.beta.skills` in the Claude SDK releases of August 27, 2026: Python 1.2.0, TypeScript 0.122.0, Go 1.68.0, Java 2.59.0, Ruby 1.67.0, and C# 12.44.0. In those versions the beta namespaces return the same shapes as `client.files` and `client.skills`. The headers still have an effect: a request that sends one keeps receiving the beta shapes.